**Decision Guide: Does the IBISWorld Plugin Fit the Work?**

Three questions help a Claude user judge whether the IBISWorld plugin, listed in the Claude marketplace, matches a piece of work.

*Is the task one that the listing names?* IBISWorld's listing names three activities: sizing markets, forecasting trends and assessing risk. It says these can be done "without ever leaving Claude." The fields that it mentions are banking, consulting, accounting and sales, along with "other strategic workflows."

*Is the needed data among the types on offer?* The plugin gives access to the following material:

- revenue and employment statistics
- financial ratios
- risk scores
- cost structures
- trade data
- analyst-written insights
- other industry statistics

A consultant who wants to size a market, for example, would find revenue statistics on this list, and a banker who wants to assess risk would find risk scores and financial ratios.

*Does the subject of the query appear among the tools?* The plugin provides eight tools. Six have names that begin with `search_`, and two have names that begin with `fetch_`:

```
search_company
search_industry
search_industry_region
search_procurement
search_business_environment
search_segment_benchmark
fetch_metadata
fetch_chapters
```

The subjects named in the six search tools are company, industry, industry region, procurement, business environment and segment benchmark. The two fetch tools name metadata and chapters.